**URL for chatting with Claude?**

Go to claude.ai. That address is the home of Chat, Anthropic's name for this particular way of reaching Claude.

Chat is one interface among five. When someone points you to "Claude Desktop," "Claude for iOS," or "Claude for Android," they mean a different interface from the claude.ai site, and the same goes for the Claude Console / API. If all you want is the Chat interface, claude.ai is the address to type in.